**Q: Two ideas for our Claude API setup: pin some inference to Europe, and split traffic between geos to get more rate limit. Will either work?**

Neither works under the current limitations of Claude data residency:

- **Rate limits are shared across all geos.** Splitting traffic between US-only and global requests doesn't give each a separate allowance.
- **Inference geo has two values.** The `inference_geo` parameter, which controls where model inference runs on Claude 4.6 and later models, accepts only `"us"` and `"global"`. There is no value that pins inference to Europe.
- **Workspace geo has one value.** This setting controls where data is stored at rest and where endpoint processing occurs. Only `"us"` is currently available, and it can't be changed after workspace creation.